**Saving the Excel model that a skill generated**

After Claude answers a skills request, a generated workbook still has to be retrieved. The Claude Cookbook notebook "Building custom Skills for Claude", published October 15, 2025, first checks whether the response contains any file IDs and skips the download when there are none. Otherwise it downloads everything into its `outputs` directory using the prefix `dcf_model_` and prints a summary. Three Python helpers do the work, `extract_file_ids`, `download_all_files` and `print_download_summary`, all imported from the notebook's own `file_utils` module rather than the Anthropic SDK.

```python
OUTPUT_DIR = Path.cwd().parent / "outputs"

file_ids = extract_file_ids(response)  # response from the skills request
if file_ids:
    results = download_all_files(
        client, response, output_dir=str(OUTPUT_DIR), prefix="dcf_model_"
    )
    print_download_summary(results)
```